Collecting many rows of data while following multi-hop retrieval chains looks like work to split between models. Anthropic tested that on 220 such questions from 15 domains, the DeepWideSearch benchmark, running each configuration 3 times. One configuration was an orchestrator, in which a model delegates to a worker, with Claude Sonnet 5 as the worker. An equal result came at 29% lower cost from Claude Fable 5 with its effort, the Claude Platform setting that trades cost for intelligence, set to `low`.